**The Beta badge and Beta token on an MCP tunnel page**

A **Beta** badge on a tunnel's page in claude.ai marks that MCP tunnel as a research preview tunnel. The label **Beta token** signals the same thing, and so does a page that lacks a **Connect tokens** section. Any one of the three signs is enough. An organization on Claude Enterprise that already has such a tunnel should read the guidance on upgrading from research preview before it begins a new tunnel setup.